A developer prototyping a notes assistant wants to try an OAuth-protected server today, before building any sign-in screen. The MCP connector, the beta Messages API feature for remote Model Context Protocol (MCP) servers, needs an access token for such a server.

The MCP inspector can walk through getting one for testing. It needs Node.js and starts with:

```bash
npx @modelcontextprotocol/inspector
```

1. In the left sidebar, set **Transport type** to **SSE** or **Streamable HTTP**.
2. Enter the server's URL.
3. On the right, after **Need to configure authentication?**, click **Open Auth Settings**.
4. Click **Quick OAuth Flow** and authorize on the OAuth screen.
5. Work through **OAuth Flow Progress**, clicking **Continue** until **Authentication complete** appears.
6. Copy the `access_token` value.

The copied value is pasted into `authorization_token` in the server's entry under `mcp_servers`.